Before doing anything else, a translation agency's Python service tidies every incoming JSON body: it parses it, sorts the keys and serializes it again. The service rules on employee prompts to Claude, and since the developer added an authenticity check, no call from Anthropic passes.

The tidying step is the cause. With Inference hooks (Claude Enterprise organizations only), each signature is an HMAC-SHA256 over the `webhook-id` header value, a dot, the `webhook-timestamp` value, another dot, and the raw body bytes. The body has to be hashed exactly as it arrived, before any JSON parsing or re-encoding.

```python
payload = f"{message_id}.{timestamp}.".encode() + body
expected = b"v1," + base64.b64encode(
    hmac.new(key, payload, hashlib.sha256).digest()
)
```

Here `message_id` and `timestamp` come from those two headers, `body` is the untouched `bytes`, and `key` is the decoded signing secret. Parsing can happen once the signature matches.